`"indeterminate"` is a `reason_code` with two readings under the `auto` permission policy of Claude Managed Agents (beta), depending on the outcome it accompanies. Paired with `ask`, it says the server reached no determination and the call is paused for your approval. Paired with `deny`, it says the server refused the call without any determination, as happens when the organization is out of credits or at a spend limit. A `deny` under `auto` is therefore not proof that the call was judged dangerous.